`agent.thinking` is one of the two values accepted by `event_deltas[]`, the live-preview opt-in for Claude Managed Agents streams. Previewing it produces only an `event_start`, which signals that thinking has started. No `event_delta` events come after it. The buffered `agent.thinking` event that concludes the preview holds no thinking content either, so it serves purely as a progress signal.